**Q: A teammate swears that the meeting password key is spelled differently depending on which Zoom web view you use. That sounded like a typo to me, but is she right?**

She is right. In the Zoom Meeting SDK for Web, the full-page Client View's `ZoomMtg.join()` takes `passWord`, with a capital W. The embeddable Component View's `client.join()` takes `password`, all lowercase. The zoom-meeting-sdk-web skill in the partner-built Zoom plugin says to check this spelling, along with signature generation, when a join fails.

```javascript
// Client View
ZoomMtg.join({
  signature: signature,
  meetingNumber: '1234567890',
  userName: 'User Name',
  passWord: 'meeting-password', // Capital W!
  success: (res) => console.log('Joined meeting:', res),
  error: (err) => console.error('Join error:', err)
});

// Component View
await client.join({
  signature: signature,
  sdkKey: SDK_KEY,
  meetingNumber: '1234567890',
  userName: 'User Name',
  password: 'meeting-password',  // Lowercase!
});
```